**Q: A teammate told me hookify can work out a rule from our conversation if I don't give it any instructions. Is that true, and how else can I make rules?**

It's true. Running `/hookify` without arguments makes the hookify plugin analyze the recent conversation to find behaviors you want to prevent. That is one of three ways to create a rule.

A second way is to give the command an explicit instruction, which it analyzes before creating the appropriate rule file:

```
/hookify Don't use console.log in production files
```

The third way is manual. You create a file such as `.claude/hookify.my-rule.local.md` yourself, with YAML frontmatter holding fields such as `name`, `enabled`, `event` and `pattern`, followed by the message that Claude sees when the rule triggers.